**`endpoint.url_validation` in Zoom Webhooks**

`endpoint.url_validation` names the response a Zoom webhook endpoint has to implement for URL validation. A correct response contains two values:

```
plainToken
encryptedToken
```

The webhooks troubleshooting guide in the Zoom plugin for Claude, part of the anthropics/knowledge-work-plugins repository, gives a correct implementation of this response as the fix when validation fails and the webhook endpoint can't be enabled in Zoom Marketplace.